Range violations, unvalidated codes, conflicts and the long-note caveat are collected as bullets for the clinical reviewer who checks an extraction from a clinical note. The bullets appear under the label Flags, placed below the review table. Claude is instructed to produce this list in Step 4, the review-output step, of clinical-note-extract, a skill that Anthropic publishes in the healthcare plugin of its GitHub repository anthropics/healthcare.